A text adventure game calls Claude from a dozen places: room descriptions, character dialogue, hints. After each call the developer has pasted a line that prints how the request went, and new call sites keep missing it.

Middleware in the Anthropic Rust SDK (beta) solves this in one place. Middleware is your own code that runs around each request, and logging is a typical use. Build it with `middleware::from_fn`, which takes an async closure that receives `request` and `next`. Calling `next.run(request)` passes the request along and yields the response, which the closure then returns.

```rust
let log = middleware::from_fn(async |request, next| {
    let response = next.run(request).await?;
    println!("{}", response.status());
    Ok(response)
});
let client = ClientBuilder::from_env().middleware(log).build()?;
```

Registering it with `.middleware(log)` on the builder means that requests sent through this client print their status, and the pasted lines can be deleted.